Any MCP server in the right category works with Anthropic's Operations plugin, even when it is not among the servers pre-configured in the plugin's `.mcp.json` file. This follows from how workflows are written: they name kinds of tools, like a knowledge base, a project tracker or an ITSM (service management) tool, and not particular products. CONNECTORS.md, the plugin's connector document in the knowledge-work-plugins repository, calls this property being "tool-agnostic".